**I put the current time and working directory in my system prompt on every Claude API call. Now I'm seeing `system_rerendered`. What's wrong with that?**

Rebuilding the prompt edits the conversation. For preserved thinking, the Claude API checks that everything before a replayed `thinking` block is unchanged, and that includes `system`. The pattern `system_rerendered` (kind `system_changed`) means the prompt was rebuilt with per-request content: time, cwd, an account line, memory or instruction files, flags, or version strings.

Render the prompt once, store its bytes with the conversation, and replay those bytes on every request. Facts that hold for the session belong in the first turn. When something changes later, append a message with `role: "system"` and leave the top-level prompt alone. Appended system messages need a model that accepts them; Claude Sonnet 5, for example, does not.